Openings on a regional job board appear and close all day. The developer of its chat assistant pastes a morning export of every listing into the prompt, which is enormous and stale by lunch.

Content that changes like this suits tool-based search results on the Claude API: a custom tool runs the query on demand and returns `search_result` blocks (citable text with a source and title) in its tool result. This method is meant for real-time searches and dynamic RAG (Retrieval-Augmented Generation) applications. A tool definition in Python:

```python
jobs_tool = {
    "name": "search_jobs",
    "description": "Search current job listings",
    "input_schema": {
        "type": "object",
        "properties": {"query": {"type": "string", "description": "The search query"}},
        "required": ["query"],
    },
}
```

The tool should return only the most relevant listings, so the context doesn't overflow. When a search fails, it should return an appropriate message, such as a plain text block saying nothing was found.